**Q: My office manager answers some of our customer emails. If she's already replied in a thread, the Small Business plugin's inbox-manager is supposed to stay out of it, right?**

Right. When someone else at the business has already replied in a thread, the inbox-manager skill in Anthropic's Small Business plugin tells Claude to leave that thread alone and note it. The skill's triage rules give two reasons. Replying underneath a colleague looks disorganized, and it undercuts the person who handled the matter. In your case, the instruction is to note the thread for you without adding a second response below your office manager's.